**Editorial review: a draft listing for Teaching AI Fluency**

A teaching center drafted this listing for its staff newsletter:

> "Teaching AI Fluency is a 2-hour Claude Academy course by Anthropic alone. It presents the one correct way to teach the 4D AI Fluency Framework and grades only finished work. You must use Claude.ai. All rights reserved."

The reviewer returned five corrections.

**Length.** The course takes 4.5 hours, not 2, and includes 1 quiz. The listing could add that a final assessment after the course leads to a completion badge.

**Copyright and license.** Crediting Anthropic alone is wrong, and so is the closing line. The copyright, dated 2025, belongs to Rick Dakan, Joseph Feller, and Anthropic, and the course is released under the CC BY-NC-SA 4.0 license. An acknowledgment can also note partial support from Ireland's Higher Education Authority, given through the National Forum for the Enhancement of Teaching and Learning.

**Teaching approach.** No single method is prescribed. Educators pick from four approaches (linear, non-linear, focused, or loop-based) and adjust the one they pick for their students and context.

**Assessment.** Outcome-based assessment is one of three strategies for evaluating the framework's 4D competencies. Process-based and reflection-based strategies belong in the listing too.

**Tool.** Claude.ai is what the examples use, and it is not a requirement. Learners are advised to have some AI chat tool for hands-on practice, and any chatbot works. The listing should also mention the other recommendation, which is that learners have active teaching or curriculum development responsibilities.